**`client.beta.sessions.create` with a budget (Python SDK)**

`client.beta.sessions.create` starts a Claude Managed Agents session (beta), and its optional `budget` argument attaches a spend cap to that session. In the Python call below, the amount `"125"` is counted in US cents, so the cap is $1.25. The returned session exposes the cap at `session.budget.max_list_cost.amount`.

```python
session = client.beta.sessions.create(
    agent=agent.id,
    environment_id=environment.id,
    budget={
        "type": "limit",
        "max_list_cost": {"amount": "125", "currency": "USD"},
    },
)
print(session.id, session.budget.max_list_cost.amount)  # sesn_01... 125
```